**Q: Disabled shell commands. Now data analysis in Chat is gone. Related?**

Yes, directly. In Claude for Government, the **Shell commands** setting lets Claude run shell commands during tasks in Claude Desktop and Claude Code, and it is on by default. Two other features depend on it. Turning it off also turns off **Advanced file analysis in Chat**, which lets Claude run code in a sandbox for data analysis, and the **Terminal panel tools**, which let Claude run commands in the Code tab's Terminal panel. If you wanted oversight rather than a full shutdown, leave it on and consider **Require approval for each command** on the same **Config** page.